In Claude Tag, a preference or correction saved in a direct message (DM) with Claude shapes only that DM. What Claude learns there stays with you. The same preference or correction said in a public channel has a wider effect, since it helps everyone in that channel. When the whole group should benefit from it, ask in the channel instead of the DM.